**Q: How are libraries and their licenses documented in a claude-code-playground entry? And what if one isn't permissively licensed?**

The entry README template in Anthropic's claude-code-playground repository uses a Dependencies table with one row for each runtime or build dependency:

```
| Name | Version | License (SPDX) | Source |
| --- | --- | --- | --- |
| ... | ... | ... | ... |
```

The license column takes the license's SPDX identifier, and the template gives MIT, Apache-2.0, BSD-3-Clause and ISC as examples. Any license that is not permissive has to be flagged in the pull request. An entry that depends on nothing writes "None" in this section.